**Q: Prototype due Friday. Quickest sensible starting point for Claude computer use if I can pick Python or TypeScript?**

Either language works: start with the computer toolset class in the Claude SDK for Python or TypeScript. Computer use is a client-side tool, meaning Claude requests desktop actions such as `screenshot`, `left_click` or `type` and your application answers each one. The class parses each action and builds its result, which spares you from writing that layer by hand.

The class is in beta, even though the underlying computer toolset (`computer_toolset_20260801`) is generally available with no beta header. You also still provide the desktop, which must be a sandboxed environment such as a dedicated virtual machine or a container with minimal privileges.